`/reload-plugins` in Claude Code also handles missing plugin dependencies. When a reloaded plugin lacks a dependency and Claude Code is able to resolve it, Claude Code installs that dependency. A reload that applies then lists it in the summary as `(+ N dependencies: <names>) resolved`. In two cases a follow-up is needed: Claude Code held the reload back, or the summary reads `installed but not applied`. Either way, run:

```text
/reload-plugins --force
```